The Antitrust Policy of the Model Context Protocol (MCP) project sets a compliance commitment for participants and contributors, which it collectively calls "participants". They will use their best reasonable efforts to comply in all respects with every applicable state and federal antitrust and trade regulation law, and with the applicable antitrust/competition laws of other countries. The policy refers to all of these together as the "Antitrust Laws".